**Question:** AWS shop, Claude Desktop on 3P. Can SSH remote sessions use our SSO login or a named profile?

**Answer:** Yes, on a Linux or macOS host with a sign-in on the host. There, Amazon Bedrock and Claude Platform on AWS both support AWS sign-in (IAM Identity Center) and a named AWS profile. Before Claude Desktop 20.12914.0, the only host sign-in that works is an Amazon Bedrock named profile. Both providers refuse these kinds on a Windows host. They also refuse a named profile with `inferenceBedrockAwsDir` not below the user's home directory, or with no `inferenceBedrockProfile` where the folder is `~/.aws`. The alternatives in Claude Desktop on third-party (3P) are a bearer token, identity provider sign-in or credential helper for Bedrock, and an API key or credential helper for Claude Platform on AWS.